# Questions researchers ask about the Claude Team plan for scientists

The Claude Team plan for scientists is a discounted Claude Team subscription for verified academic and non-profit research groups. It has two seat types, Standard and Premium.

**My analyses run for a long time. Which seat suits them?**
A Premium seat is the one built for heavier work. It adds five times more usage, along with higher limits for long-running analyses.

**What if the project outgrows a seat altogether?**
Look at AI for Science. This is Anthropic's grant program for ambitious research projects that need more capacity than a seat provides. It is application-based, and Anthropic reviews applications on merit.

**I do research at a company. Can my team use the plan?**
It isn't the right fit for that setting. For-profit companies, contract research organizations, and industry R&D teams should turn to the standard Team and Enterprise plans, which can be compared at claude.com/pricing.

**Will Anthropic train models on what our group types into Claude?**
Not by default. User data from Team and Enterprise plans is not used to train Anthropic's models by default, and that includes the plan for scientists.

**Is there an exception to that default?**
Yes, in two cases. If you explicitly opt in, or if you submit feedback, those conversations may be used to improve Anthropic's models or products.